**Reaching both Claude and an MCP server from Kotlin**

A Kotlin chatbot built on the Model Context Protocol (MCP) needs one object for calling Claude and another for talking to the MCP server. For Claude, the "Build an MCP client" tutorial uses the Anthropic Java SDK's `AnthropicOkHttpClient` builder with an API key. For the server, it constructs the MCP Kotlin SDK's `Client` with an `Implementation` that carries a name and a version. Both objects are private properties of one class, `MCPClient`, whose constructor takes the key.

```kotlin
class MCPClient(apiKey: String) : AutoCloseable {
    private val anthropic = AnthropicOkHttpClient.builder().apiKey(apiKey).build()
    private val mcp: Client = Client(
        clientInfo = Implementation(name = "mcp-client-cli", version = "1.0.0")
    )
    // remaining properties, methods and close() go here
}
```